In Java, a user's prompt to Claude does not have to be written out as a role-and-content pair. The Anthropic Java SDK accepts the plain string through a builder method, `addUserMessage`, chained next to the model choice and the max tokens setting. Calling `build()` yields the parameters, and the Messages API request goes out when they are passed to `client.messages().create`. The chain begins at `MessageCreateParams.builder()`, shown here for the `claude-opus-5-6` model with an existing `client`:

```java
var params = MessageCreateParams.builder()
    .model(Model.CLAUDE_OPUS_5_6)
    .maxTokens(1000)
    .addUserMessage("How do tides form?")
    .build();
Message message = client.messages().create(params);
```